**`/terminal-setup` in iTerm2**

`/terminal-setup`, when run in iTerm2, enables the option "Applications in terminal may access clipboard", found under Settings → General → Selection. Claude Code turns this on so that its `/copy` command can write to your system clipboard. The command detects iTerm2 even when you run it from inside tmux. Restart iTerm2 afterward, since the change takes effect only after a restart.